Tomás is writing a morning digest for a hospital network's IT desk that should show only the cap-raise requests still awaiting a decision, fifty at a time. His draft downloads everything and discards most of it.

Query parameters can do the filtering. `GET /v1/organizations/spend_limit_increase_requests` in the Claude Enterprise Admin API (public beta, Enterprise organizations with usage credits enabled, `read:spend_limits` scope) accepts four of them. `status[]` takes `pending`, `approved` or `denied`, is repeated for several values, and defaults to all. `actor_ids[]` narrows results to requesters by `user_...` ID. `limit` sets rows per page from 1 to 1000, with a default of 20. `page` takes the `next_page` value from the previous response.

```bash
curl "https://api.anthropic.com/v1/organizations/spend_limit_increase_requests?status[]=pending&limit=50" \
  -H "x-api-key: $ANTHROPIC_ADMIN_KEY"
```

A history view of decided requests would use `status[]=approved&status[]=denied`.